# Migration guide: replacing HMAC-signed tokens before adopting Workload Identity Federation

Workload Identity Federation (WIF) lets a workload trade a JWT from its identity provider for a short-lived Anthropic access token at `POST /v1/oauth/token`. The JWT travels in the `assertion` field. A provider that currently signs with HMAC has to change before any exchange can succeed.

**Step 1: switch the signing algorithm.** Anthropic refuses `HS256`, `HS384`, `HS512` and `none`. Pick an asymmetric algorithm from the RSA or ECDSA families: RS256, RS384, RS512, PS256, PS384, PS512, ES256, ES384 or ES512.

**Step 2: label the key.** Put a `kid` (key ID) in each JWT header, and make sure that it matches a key in the issuer's JSON Web Key Set (JWKS). A token with no `kid` is rejected.

**Step 3: emit the mandatory claims.** Every token needs `sub`, `iat` and `exp`. The `iat` value cannot lie in the future, and the `exp` value has to. Anthropic allows 30 seconds of leeway on `exp`, `nbf` and `iat` to absorb clock skew between machines.

**Step 4: measure the result.** The whole assertion must be 16 KiB or smaller, so check the size of the newly signed token.

**Step 5: decide about `jti`.** When the token includes a `jti` claim, it can be exchanged once per issuer, and a second attempt with the same value is rejected as a replay. The issuer's `check_jti` field governs this behavior and is enabled by default. If your workload used to resubmit one token several times, have it obtain a token with a new `jti` for each exchange. Tokens that have no `jti` claim fall outside the single-use check.